**Q: Disabled Claude API telemetry destination: which reason values exist?**

There are four. A telemetry destination is an OpenTelemetry destination registered through the Claude API's beta Telemetry Destinations endpoints, and the `reason` of its disabled state has the type `BetaTelemetryDestinationDisabledReason`. The values fall into two groups:

- `caller` means that a caller disabled the destination.
- `sustained_failure`, `invalid_address` and `redirect` are the reasons given when the API disabled the destination automatically.

Any value other than `caller` therefore shows that the API, rather than a request from a caller, turned the destination off.